An AI tutor that delivers meaningful educational experiences and helps every child succeed, rather than one that just generates headlines, was the aim one founder said he looked forward to pursuing with Anthropic. When Anthropic's case study was written, his company was already collaborating with Anthropic to transform how AI serves education. The founder was Tim Novikoff, and the company was Super Teacher, which offers AI tutoring for elementary schools using Claude.